Unmarked text is a possible result when a developer tunes sampling on certain Claude models. Take a story generator on Claude Sonnet 4.5 that changes `temperature` from its default: its stories might come back without Anthropic's text watermark. Changing `top_p` or `top_k` instead does not avoid the risk, since a non-default value for any one of the three parameters can have this outcome. Besides Claude Sonnet 4.5, the warning applies to Claude Sonnet 4.6, Claude Haiku 4.5, Claude Opus 4.5, Claude Opus 4.6, and Claude Opus 3 (model access on request).